**Q: How does Claude actually reach my boards when I use the Miro plugin in Claude Code?**

The link is the Miro connector, which is included in the Miro plugin for Claude Code. The connector links Claude to your Miro boards through the Miro MCP server, and it uses OAuth, an authorization standard, to do so. The plugin therefore has two kinds of parts. Its custom skills, such as `/miro-browse` and `/miro-diagram`, handle tasks like summarizing a board or creating a diagram, while the Miro connector supplies the connection to the boards. According to the plugin's marketplace listing, the plugin handles authentication and permissions automatically.